`@anthropic-ai/foundry-sdk` is the npm name of the Anthropic SDK for Microsoft Foundry. It is a TypeScript library that gives convenient access to the Claude API via Microsoft Azure AI Foundry. A program imports the `AnthropicFoundry` client from the package, points it at a Foundry resource by name, and then sends messages to Claude through Foundry.

```ts
import { AnthropicFoundry } from '@anthropic-ai/foundry-sdk';
```